"iOS-first support escalation" is scenario four in the iOS Video SDK guidance of the Zoom plugin, which is partner-built and stored in Anthropic's knowledge-work-plugins repository. It covers a transition from text support to live video that takes place inside the app. Throughout that move, the app persists the case context while the state of the session changes.